**Q: My MCP server in Python keeps its documents in `docs`, keyed by name. What's the shortest way to let clients get all the names?**

Write a direct resource. In the Model Context Protocol (MCP), that means a resource whose URI is static and has no parameters. With the MCP Python SDK it looks like this:

```python
@mcp.resource(
    "docs://documents",
    mime_type="application/json"
)
def list_docs() -> list[str]:
    return list(docs.keys())
```

The `@mcp.resource()` decorator registers the function at the address `docs://documents`. Setting `mime_type` to `application/json` hints to clients that structured JSON is coming back. The function returns an ordinary Python list of strings, and the SDK serializes it automatically. A client that requests `docs://documents` receives the list of names, which it can use for something like autocomplete.